**Our team uses Claude Platform on AWS. Which models there can build on reasoning we send back from earlier turns under preserved thinking, and does that include Mythos?**

Seven models are covered, and the Claude Mythos models aren't among them. Preserved thinking, which determines the earlier thinking blocks a model can use, is available on Claude Platform on AWS for Claude Fable 5.2, Claude Fable 5.1, Claude Opus 5.6, Claude Opus 5.5, Claude Sonnet 5.6, Claude Sonnet 5.5, and Claude Haiku 5.5.

The same seven apply whether you use the Messages API or Managed Agents. Claude Mythos 5.2 and Claude Mythos 5.1 have preserved thinking listed elsewhere, for example on the Claude API and on Amazon Bedrock (bedrock-runtime).